**Unresolved tool events block standalone system context**

An application fetches fresh context and tries to send it by itself while the agent is paused on an unanswered tool call. The Claude Managed Agents (beta) API rejects that `system.message`, and pairing it with a `user.message` is rejected too, until the pending tool events are resolved. Only a session with async tools (tools called from scripts the agent writes) can take that pair, with the user message placed first. The restriction holds while the session is idle and its stop reason is `requires_action`.